**Throughput question: do tokens served from Claude's prompt cache use up my quota?**

*We send a large cached manual with every request, and I'm sizing capacity for a launch.*

On the Claude API, most models leave cache reads out of the input-token rate limit. A cache read happens when a request reuses a prompt prefix that was stored earlier with `cache_control`. Haiku 3.5 is the documented exception, so check the rate-limit documentation if you call that model.

This makes cache warmth part of capacity planning. When the entry for your manual expires during a quiet spell, the next request can't read it from the cache. Keeping the entry alive across such gaps can raise your effective throughput under the same limit, and it also lowers the bill.